A team lead at a design agency, Yusuf, asks to be allowed to edit the company's central Claude Code policy himself so that he stops waiting on IT. Hannah, who administers the agency's Claude organization, has to decide what that would take.

Claude Code server-managed settings, available on Claude for Teams and Claude for Enterprise plans, are edited in the claude.ai console under **Organization settings > Claude Code > Managed settings**. Two roles can manage them: **Primary Owner** and **Owner**. Yusuf would need one of those roles to view and edit the configuration.

Hannah should weigh that carefully. A settings change can apply to all users in the organization, so an edit meant for Yusuf's team could reach every developer at the agency. Access to server-managed settings should be restricted to trusted personnel, and she may prefer to keep making his changes for him.